**Q: People on my team dump one-page ideas into a folder. Can Claude Cowork turn those into RFC drafts every morning without me starting it?**

Yes, with a scheduled task. Create one either by asking Claude or by opening Scheduled in the sidebar. A request like this sets it up:

```
Set up a scheduled task for weekdays at 9am: check RFCs/inbox for new one-pagers, run /system-design on each one, and write the structured draft to a numbered folder under RFCs/.
```

Every weekday at 9am, the task picks up new one-pagers from RFCs/inbox, runs /system-design (the Engineering plugin's design skill, which you can customize first) with prior-art lookup, and saves a structured first draft in a numbered RFC folder.